`group_by` in the SDK for the Usage and Cost Analytics API takes whatever follows `group_by[]=` in the URL form, such as `claude_project_id` or `tags.claude_project[cost_code]`. It is `--group-by` in the `ant` CLI, `groupBy` in Java and PHP, and `GroupBy` in C# and Go. Its companion `claude_project_ids` takes project IDs to filter on and is named `--claude-project-id` (CLI), `claudeProjectIds` (Java), `claudeProjectIDs` (PHP), `ClaudeProjectIds` (C#) and `ClaudeProjectIDs` (Go). Project reports are in beta, header `analytics-usage-cost-2026-08-24`.